Launch schedules at a hotel-booking platform always include buffer time for outside approvals. For the new login with Claude accounts, the product owner has blocked out time for Anthropic's review, plus more for a logo swap planned for the following month. The company pays Anthropic by invoice.

That billing arrangement removes both waits. When Anthropic invoices your organization, which is called invoiced billing, a Sign in with Claude OAuth app is live as soon as you publish it from the Claude Console. Changes to the app need no review either, so the logo swap won't send it back for one.

The standard path differs: a published app sits **In review** unless Anthropic approves it at once, and a new name, logo, or homepage returns a live app to review. Sign in with Claude is a Beta Service, so these behaviors can change.